A trial attorney has one thin email on causation and suspects a drafting tool might pad the row with plausible assumptions. Anthropic's /claim-chart skill, in the litigation-legal plugin of the claude-for-legal repository, has a guardrail called "no silent supplement" for this case. Thin evidence is to be marked `needs-evidence` or `gap`, not extrapolated. Claude is told not to close a gap from web search, from training data or from "how these cases usually go."

A related guardrail on decision posture applies when it is uncertain whether an element is met. The instruction is to flag and not decide, using the `partial` state to tell the attorney what part is missing. Under these instructions, the weak causation row should reach the attorney visibly flagged, and the judgment about whether the email suffices stays with her.